**Q: We're rolling out Claude Desktop as a third-party deployment. Can I give everyone the same Quick Entry shortcut, or none at all?**

You can set a default. Claude Desktop v3.1623.0 (2026-10-20) added the `quickEntryDefaultShortcut` setting for third-party (3P) deployments. Give it a shortcut to make that the Quick Entry shortcut, or set it to `off` so there is none.

The setting reaches only users who have not chosen their own Quick Entry shortcut in Settings. Someone who already picked a key combination there is outside its scope, so `off` removes the shortcut for people on the default and does not override a personal choice.